Error handling in a Claude Enterprise session exporter should separate a temporary gap from a feature the parent organization lacks. Temporary unavailability of session listings or captured content comes back as 503. Lack of local sessions at the parent organization level comes back as 404 with the text `Local sessions are not available.` Both responses can come from any of the three Compliance API local session endpoints, which list sessions from users' machines, retrieve one session's metadata, and return a transcript.